`GET /api/meetings/:meetingId/status` is the status endpoint of the meeting dashboard example in the Zoom plugin for Claude (`anthropics/knowledge-work-plugins`). For a meeting missing from the example's store, it returns HTTP 404 with the error "Meeting not tracked". For a tracked meeting it returns `id`, `topic`, `status`, `participants_in_meeting`, `total_participants`, `events_count` and `last_event`, with `status` defaulting to `'scheduled'`.

```javascript
res.json({
  id: meeting.id,
  topic: meeting.topic,
  status: meeting.status || 'scheduled',
  participants_in_meeting: meeting.participants.filter(p => p.status === 'in_meeting').length,
  total_participants: meeting.participants.length,
  events_count: meeting.events.length,
  last_event: meeting.events[meeting.events.length - 1]?.type
});
```